A network engineer at a publishing house restricts the Claude Enterprise organization to company addresses. Chat in the browser works from the office, yet Claude in Chrome and Cowork fail on the same laptops. All traffic passes through a corporate proxy that routes different hosts through different exits.

The routing is the likely cause. The Claude Enterprise IP allowlist, in beta, permits covered apps only from listed IP ranges, and some features connect through a separate host, `bridge.claudeusercontent.com`. Those features are Claude in Chrome, Cowork, Remote Tools, and work across apps in the Office add-ins. If the proxy sends that host out through an address that differs from the one used for `claude.ai` and `api.anthropic.com`, the second address must be listed too. The engineer should find the exit address for `bridge.claudeusercontent.com` and have an owner add it.